**A teammate insists that "re-verify before responding" is free insurance and can't hurt. We're on Claude Opus 5. Who's right?**

It isn't free. Claude Opus 5 is good at spotting and repairing its own mistakes with no prompting, so the line asks for a re-check that the model is already doing. The instruction compounds with that built-in behavior: you pay more, and the results are no better. "Double-check your answer" has the same effect, as do explicit verification instructions, which cause over-verification on this model. For Claude Opus 5 prompts, leave these re-check phrases out and remove the ones you inherited.